**Figma and Notion connectors for a brand skill in Claude Cowork**

The Figma and Notion connectors let Claude work directly with a design team's systems while it builds a brand skill, a reusable command such as /on-brand, in Claude Cowork. Figma supplies published variables, type styles and components straight from the library file. Notion supplies the brand guidelines and the voice doc from the place where the team already maintains them. You add one connector for each tool that Claude should use, and you control the permissions and access.